Lucía builds a research tool in Python in which a main agent hands pieces of work to specialist helpers. The set of helpers depends on the topic a user picks, so her program writes helper definition files to disk at startup and cleans them up afterwards. The file handling is fragile and she wants it gone.

Programmatic subagents in the Claude Agent SDK for Python replace that workaround. A subagent is a helper agent of the kind she is generating. Version 0.1.0 added the `agents` option, which let developers define subagents inline in code and enabled dynamic agent creation without filesystem dependencies. Lucía builds her definitions at run time from the chosen topic and passes them through `agents`, so nothing has to be written to disk. She needs version 0.1.0 or later.